The clean-data-xls skill belongs to the financial-analysis vertical plugin in Anthropic's GitHub repository anthropics/financial-services. It gives Claude instructions for cleaning messy spreadsheet data. The work it covers is trimming whitespace, fixing inconsistent casing, converting numbers that are stored as text, standardizing dates, removing duplicates and flagging columns that hold mixed types of data.